# Decision Guide: Leaving Claude Sonnet 4.6 for the Current Lineup

Claude Sonnet 4.6 is a legacy model that remains available. All four current Claude models match its 1M-token context window and its 128K synchronous max output, so the choice turns on price, thinking, default effort and knowledge.

| Model | Input / output per million tokens | Thinking | Default effort | Reliable knowledge cutoff |
| :--- | :--- | :--- | :--- | :--- |
| Claude Sonnet 4.6 | $3 / $15 | Adaptive (extended deprecated) | `high` | Aug 2025 |
| Claude Sonnet 5.6 | $2 / $10 | Adaptive, always on | `medium` | Oct 2026 |
| Claude Opus 5.6 | $4 / $20 | Adaptive, always on | `medium` | Oct 2026 |
| Claude Fable 5.2 | $8 / $40 | Adaptive, always on | `high` | Jun 2026 |
| Claude Haiku 5.5 | From $0.10 / $0.50 | Adaptive | `medium` | Jun 2026 |

Adaptive thinking lets a model judge how much to think, and the effort parameter steers it. The defaults shown are those of the Claude API.

**To follow the suggested path,** pick Claude Sonnet 5.6, the current Sonnet model that Anthropic recommends considering. Its per-token prices are a third lower than those of Claude Sonnet 4.6.

**For the most recent knowledge,** Claude Sonnet 5.6 and Claude Opus 5.6 tie at October 2026.

**For the lowest listed price,** Claude Haiku 5.5 starts at $0.10 for input and $0.50 for output.

**If requests never set effort,** expect a change. Claude Fable 5.2 is the only current model that shares the `high` default of Claude Sonnet 4.6, and a move to Claude Sonnet 5.6 shifts unset requests to `medium`.